After a request is sent to the Claude API, some time passes before any token comes back. Part of that delay is a model-dependent floor, and the rest is spent reading the uncached part of the prompt. The delay ends when the response begins, including when what begins is the model's thinking and not an answer. This measure is called time to first token, abbreviated TTFT.